While drawing a diagram of who can reach the dispatch tools at an elevator-repair company, a developer lists Claude and the on-call engineers. She leaves out the outbound gateway, thinking of it as plumbing, even though the network team plans to have it decrypt all of this traffic.

The gateway belongs on the diagram. If a forward proxy inspects all connections of the Claude Enterprise MCP tunnel stack, it can read both tokens, the connect token and the setup token, and it can send its own requests to your MCP servers, the servers that provide the tools. The other choice for a proxy that intercepts TLS is to exempt the tunnel client's hostnames, `elm.relay.anthropic.com` and `maple.relay.anthropic.com`, for the stack's egress addresses only. With either choice, the `Authorization` header has to stay out of the proxy's logs.